Whether an LLM can understand a language that has no public training data was something Matillion, a data integration company, at first doubted. Claude changed that view: Matillion found that it grasped the company's format at once, without training, respected instructions and consistently produced valid pipeline definitions. The language in question was Data Pipeline Language (DPL), Matillion's proprietary YAML-based format, originally designed for humans to read. Anthropic's case study reports this without identifying the Claude version.